Outcomes are the Claude Managed Agents (beta) feature that moves a session from conversation to work. The developer describes the finished result and supplies a rubric, a set of criteria the artifact must meet. From there the harness cycles through three steps: the agent iterates, a grader scores the result, and the agent revises. The cycle stops when the artifact satisfies the rubric, when the `max_iterations` limit is reached, or when it is interrupted.